**`policyHelper.path` in Claude Code managed settings**

`policyHelper.path` names the executable that Claude Code runs as its policy helper, a program an administrator deploys to compute managed settings at startup instead of relying on a static file. The key has no default value. Whenever the `policyHelper` object is set, `path` is required inside it. A minimal `managed-settings.json` that points Claude Code at a helper looks like this:

```json
{
  "policyHelper": {
    "path": "/usr/local/bin/claude-policy"
  }
}
```